**Q: I clicked "Always allow" on the Microsoft 365 tools ages ago. Why is Claude Desktop asking me again, even in my scheduled tasks?**

That came with an update. In Claude Desktop v19.39161.1 (December 17, 2026), nine tools of the built-in Microsoft 365 connector on third-party deployments began asking for permission again despite an earlier "Always allow", and scheduled tasks were included.

The same release gave the connector new abilities: finding SharePoint sites through the `sharepoint_find_site` tool, searching for flagged email, and marking email as read or unread. That last one works only where the connector's `scope` includes `Mail.ReadWrite`, so check `scope` if Claude can't change the read state of a message.